The Fable usage-credits consent prompt in Claude Code reappears after it has been dismissed or has closed unanswered. Send another prompt where the session runs, either at the terminal or in the application hosting it, and answer the consent prompt when it returns. A background session needs one extra step: attach to it from the agents view first. When Remote Control is connected to a terminal session, replying from your device is also an option, and you can answer the consent prompt there if it appears.